# Test plan for a Claude Tag settings client

**Under test:** a wrapper around three operations of the Claude Tag API, a beta API for Claude Enterprise organizations. The operations are Set Up Slack Channel, Update Slack Channel and Update Slack Workspace.

## Request shape

1. Both update operations always send a `settings` object, because they require it. The setup operation works with or without one.
2. A request may carry any subset of the six settings. The parser expects all six in every response.
3. The serializer keeps "absent" and `null` distinct. An absent setting stays unchanged, and `null` clears it so that it is inherited again. Cover `reply_mode` and restricted pools in separate tests, since their rules differ.
4. Blank `instructions` count as clearing the instructions.

## Length boundaries

| Setting | Limit | Cases |
| --- | --- | --- |
| `instructions` | 8,192 characters after leading and trailing white space is trimmed | 8,192 is within the limit, with or without trailing spaces; 8,193 is over |
| `model` | 128 characters | 129 is over |

## Simulated failures

| Situation | Status | What the wrapper reports |
| --- | --- | --- |
| Environment or pool that the organization doesn't have | `404` | No setting stored |
| Archived environment | `400` | No setting stored |
| Another change made while the request runs | `409` (possible) | Settings probably not stored |

The `409` conflict error usually means that nothing was stored, which isn't a guarantee, so the wrapper shouldn't report certainty.

## Atomicity

Send valid `instructions` together with an archived `environment_id`. Assert that the wrapper treats both as unsaved, because one refused value keeps every setting in the request from being stored. Repeat the case through Set Up Slack Channel and assert one difference: the channel that the request set up is still set up, without those settings.